**Filing a bug or checking the backlog from Claude Code**

When a bug turns up during a Claude Code session, it can be filed in the Linear issue tracker from that same session. Questions about the issue backlog can be asked there too, feature requests can be tracked, and project statuses can be brought up to date. These four tasks become available in Claude Code through the Linear plugin.